# Troubleshooting by symptom for Anthropic Ruby SDK contributors

Each symptom below maps to a mistake documented in CLAUDE.md of anthropics/anthropic-sdk-ruby, the repository of the `anthropic` gem.

**A retried request fails with 403 on a SigV4-signing client.** Look for a signature reused across retries, a bug that has shipped twice. Every attempt is signed over the exact bytes sent, so materialize enumerable or multipart bodies beforehand; `encode_content` passes an already-encoded body through.

**A request is never retried.** If its body holds an `IO`, that is intended (`can_retry`), since a pipe can't be rewound.

**All streamed events arrive together at the end.** Streaming requests need `accept-encoding: identity`. In the same transport code, an early exit from `Net::HTTP#read_body` uses `throw`/`catch` and not `break`.

**A field is sent twice.** Request bodies are symbol-keyed, and a leftover `"model"` string key once caused such a duplicate. Convert a user hash's string keys once at the boundary.

**A name or timestamp looks wrong on the wire.** Take wire names from `Converter.dump`, which yields `format` and not `format_`. Serialize `Time` as RFC 3339 through `iso8601`, never `to_s`.

**A typed read raises after streaming.** A `nil` may have gone through a generated setter, which poisons the field even when it is declared `nil?: true`. The stream accumulator should copy a delta field only if it is present.

**A beta stream's message is incomplete.** Check for an arm naming `Models::X` without `Models::BetaX`, which silently no-ops on beta. In GA and beta alike, the accumulated message must equal the non-streaming `Message`, with all fields of `RawMessageDeltaEvent`/`MessageDeltaUsage` and their `Beta` twins folded in and both `resources/**/streaming_test.rb` suites covering it.